After a weekend migration, Priya's dashboards show no Claude traces, because a colleague switched deliveries off on Friday. Her logistics company uses Claude Platform on AWS, and she wants one complete command that turns them back on.

Update a Telemetry Destination, in the beta Claude API, changes the state of a telemetry destination, the OTLP/HTTP endpoint that receives OpenTelemetry spans. The curl pattern on Claude Platform on AWS is:

```bash
curl https://aws-external-anthropic.$AWS_REGION.api.aws/v1/organizations/telemetry_destinations/$DESTINATION_ID \
    -H 'Content-Type: application/json' \
    -H 'anthropic-version: 2026-10-21' \
    --aws-sigv4 "aws:amz:$AWS_REGION:aws-external-anthropic" \
    --user "$AWS_ACCESS_KEY_ID:$AWS_SECRET_ACCESS_KEY" \
    -H "x-amz-security-token: $AWS_SESSION_TOKEN" \
    -H "anthropic-workspace-id: $ANTHROPIC_AWS_WORKSPACE_ID" \
    -d '{}'
```

The `{}` is a placeholder, since an update must send at least one field. Priya replaces it with `{"state": {"type": "enabled"}}`. Enabling doesn't reset `delivery_health`, and the spans produced while the destination was disabled aren't delivered later.